**Before and After: Rewriting a Library Help Desk Prompt for Claude**

The first draft of the chatbot's prompt read:

```text
Help patrons with questions about borrowing and study rooms.
```

Nothing in that draft tells Claude what this library's rules are. A chatbot needs consistent context, and retrieval supplies it by grounding Claude's responses in a fixed information set. The rewrite borrows the layout of Anthropic's IT support example:

```text
You're our Library Help AI that draws on knowledge base data. Here are entries from your knowledge base:

<kb>
  <entry>
    <id>1</id>
    <title>Renew a book</title>
    <content>1. Sign in to the catalog
2. Open "My Loans"
3. Click "Renew"</content>
  </entry>
  <entry>
    <id>2</id>
    <title>Book a study room</title>
    <content>1. Open the room calendar
2. Choose a free slot
3. Confirm with your card number</content>
  </entry>
</kb>

When helping users, always check the knowledge base first. Respond in this format:

<response>
  <kb_entry>Knowledge base entry used</kb_entry>
  <answer>Your response</answer>
</response> Write some test questions for yourself and answer them using the knowledge base, just to make sure you understand how to use the knowledge base properly.
```

Five changes appear, from top to bottom. The role is now tied to the knowledge base. The entries follow in a `<kb>` block. A rule sends Claude to those entries first. A required response format comes next, and the prompt closes by asking Claude to invent test questions and answer them from the entries.

All of this text is one user message, as it is in Anthropic's version, where the role, the entries and the format share a single user prompt. The rewrite also applies two techniques at once. The `<kb>` block fixes where answers come from, while the `<response>` template fixes their shape, with `<kb_entry>` naming the entry used and `<answer>` carrying the reply.